**Advice column: "My replies look the same length, so is higher effort free?"**

*A reader writes:* I raised effort on my Claude API requests, and the answers on screen did not grow. I am tempted to leave it at `max`. I tried each level once.

*Reply:* The length on screen can hide the spending. Effort governs how many tokens Claude spends on a response, and thinking is where the levels diverged in Anthropic's own test. Across three runs of one prompt on Claude Opus 5.5, the visible reply stayed near 400–480 tokens from `low` to `max`, because the prompt dictated how long it should be.

The token counts behaved very differently. At `xhigh`, Claude Opus 5.5 used 234–275 thinking tokens and 655–722 output tokens. At `max`, those figures became 2,958–6,427 and 3,352–6,835. That was the largest step between any two neighbouring levels, about 5–10 times the output tokens for a reply of similar length. Your multiple may differ, since counts depend on the prompt and the model. Anthropic's guidance is to reserve `max` for places where you measure a gain.

Your single trial per level is a second problem. In the same test, `high` used anywhere from 19 to 116 thinking tokens, with 450–578 output tokens, while `medium` stayed within 77–97 thinking tokens. One `high` run therefore came in under every `medium` run. With variation of that size, one sample can mislead you.

Collect many prompts, send each at every level that your model supports, and average the token counts per level. Then judge the answers themselves, and keep `max` only for requests where they measurably improve.